A marine ecologist has been using Claude to talk through ideas for a study of kelp recovery. She likes the conversation, but she keeps wishing the assistant came equipped for actual research work instead of only discussing it.

Claude Science is the feature built for her situation. It is currently in beta, and it adds tools for scientific research to Claude. Examples of those tools include writing and running analysis code, searching scientific databases, and connecting to remote compute.

To try it, she goes to claude.ai/science. The beta is rolling out on Pro, Max, Ultra, Team, and Enterprise plans. If her account belongs to a Team or Enterprise organization, an Owner or Primary Owner has to turn Claude Science on before she can use it.